**Loop finished. Where's my `Message`?**

*Claude API, C#. I iterate `CreateStreaming(parameters).CollectAsync(aggregator)` to the end. Now what call returns the full reply?*

Call `Message()` on the aggregator once the `await foreach` loop has ended:

```csharp
var aggregator = new MessageContentAggregator();
await foreach (RawMessageStreamEvent streamEvent in client.Messages.CreateStreaming(parameters).CollectAsync(aggregator))
{
    // react to each event here
}
Message message = aggregator.Message();
```

The aggregator is the `MessageContentAggregator` that collected the events as your loop read them. What you get back is the final `Message` built by the Claude API C# SDK, with the content, tool inputs, stop reason and usage. Don't reach for `.Aggregate()` at this point. That would be another pass over the stream, and each pass sends a new request.